# Runbook: Operating a Claude API Service That Uses Fast Mode

**What the setting is.** Fast mode is requested with the `speed` field. It exchanges money for faster output while running the same model, and for that reason it ranks first among the tradeoff levers: capability is not what gets spent.

**Before enabling it, record these answers from the current Fast Mode documentation.**

| Question | Why operations needs it |
|---|---|
| What does it speed up? | Shows whether it touches the wait that matters here |
| How is it rate-limited? | Shapes the plan for 429 errors |
| Do fast and standard speed share cached prefixes? | Determines what a fallback costs |
| What does the price multiplier apply to? | Needed to compute spend |
| What can't it be combined with? | May conflict with features already in the request |

**When 429 rate-limit errors appear.** Decide the handling in advance. One option is to resend at standard speed. Where the two speeds do not share cached prefixes, that resent request also finds a cold prompt cache, meaning that its prompt prefix is read uncached. Expect the fallback to carry that extra delay as well as the slower output.

**When reporting on it.**

- Use timings from this service's own workload.
- Charge the spend against the service's cost limit.
- Show, alongside every fast mode result, what the changes that add no cost deliver alone, such as a specified output shape or a lower effort level, both of which reduce output tokens.
- Run the eval, the service's scored test tasks, for fast mode and for those changes alike.